An omitted `version` on an Agent Skill entry in the Claude Messages API `container` parameter means the same thing as `"latest"`. The request runs the Skill's newest version, so an upload by anyone in the workspace alters what production agents run immediately. That suits development, where new versions should be picked up automatically, while production calls for a pinned version. This Python value makes the development choice explicit:

```python
container = {
    "skills": [
        {
            "type": "custom",
            "skill_id": "skill_01AbCdEfGhIjKlMnOpQrStUv",
            "version": "latest",
        }
    ]
}
```